A user profile ID (`uprof_...`) that carries a zero data retention (ZDR) eligibility mark on Claude Platform stands for exactly one end customer, meaning the one customer of yours whose eligibility you checked. Include that ID on each request you make for this customer, and never use the profile for anybody else. When you need to see the mark again, retrieve the profile with `platform-efs-attestation-2026-11-05` in the `anthropic-beta` header, the same beta that the marking update requires.